**Will interleaving charts and commentary hurt Claude's answers?**

*My report tool alternates paragraphs and chart images in one message to `claude-opus-5-6`. Someone in code review said images after text "don't work." Should I restructure?*

The reviewer overstated it. With Claude's vision-capable models, `claude-opus-5-6` among them, images that follow text or sit between pieces of text still perform well. If the charts need their surrounding paragraphs, your layout can stay.

There is a preferred order, though: Claude works best when images come before text. It parallels the advice for text prompts, where placing long documents ahead of the query improves results. Where your use case allows it, put the image block first in the message's content list:

```python
"content": [
    {"type": "image", "source": {"type": "base64", "media_type": "image/png", "data": chart_data}},
    {"type": "text", "text": "Summarize this chart."},
]
```